The `image` annotation type in the view-pdf skill (Anthropic's pdf-viewer plugin) places signatures, initials and logos on a PDF page. Its `imageUrl` accepts a local file path or an HTTPS URL, but data: URIs are not accepted. If dimensions are omitted, they are detected automatically. Users can also drag and drop images directly onto the viewer. A signature placed this way is a visual image, not a certified or cryptographic digital signature.